**`supportedProtocolVersions`**

`supportedProtocolVersions` is a field of the MCP Server Card, the static metadata document that describes a remote Model Context Protocol (MCP) server under SEP-2127 (Final, Extensions Track, created 2026-01-21). It lets an MCP client determine whether it can attempt a connection to the server. The field covers protocol versions only; capabilities and extension support are not advertised in the initial card format and come from live protocol negotiation.